**Get Service Account Workspace Member and archived workspaces**

Get Service Account Workspace Member, the beta Claude API endpoint that retrieves a service account's membership in a workspace, returns a 400 error when the workspace is archived. The workspace is the one identified by the `workspace_id` path parameter. This status differs from the one for an archived service account, which is 404, so code that handles errors from this endpoint should expect 400 for the archived workspace case.